Removing a telemetry destination with AWS credentials takes a region, an access key pair, a session token, a workspace ID and the destination's ID:

```bash
curl https://aws-external-anthropic.$AWS_REGION.api.aws/v1/organizations/telemetry_destinations/$DESTINATION_ID \
    -X DELETE \
    -H 'anthropic-version: 2026-10-21' \
    --aws-sigv4 "aws:amz:$AWS_REGION:aws-external-anthropic" \
    --user "$AWS_ACCESS_KEY_ID:$AWS_SECRET_ACCESS_KEY" \
    -H "x-amz-security-token: $AWS_SESSION_TOKEN" \
    -H "anthropic-workspace-id: $ANTHROPIC_AWS_WORKSPACE_ID"
```

The region appears in both the host and the `--aws-sigv4` signing value, and the removed destination can't be restored afterward. This SigV4-signed curl call is the Claude Platform on AWS form of Delete a Telemetry Destination.